There are two ways a secrets-file secret, or a Google Cloud ID token created by a Claude Tag self-hosted Agent Proxy, can end up with Anthropic. One is a response that hands it to the session, because a service repeated it or a call made with the proxy's cloud identity returned it. Content a session reads can get to Anthropic, for example in the transcript. The other is configuration: listing an Anthropic host in the entry's `allowed_hosts`. Outside those two cases, the value isn't sent to Anthropic.